**What "limited availability" means in Anthropic's Bedrock model list**

Two entries among the Claude models on Amazon Bedrock are marked as having limited availability. An organization can use them only after verification through one of Anthropic's programs, such as the Cyber Verification Program. One entry has the base ID `anthropic.claude-mythos-5-1` and takes the `global` and `us` prefixes. The other, `anthropic.claude-mythos-5-2`, takes those two plus `eu`. These are Claude Mythos 5.1 and Claude Mythos 5.2.